Translators at a subtitling agency keep two windows open all day: claude.ai in one, and a glossary of approved character names and catchphrases in the other. They paste entries across by hand. The agency's developer has already put the glossary behind a Model Context Protocol (MCP) server that freelancers reach over the open internet, and he wants Claude to look terms up itself.

In claude.ai, a server like this one is added as a custom connector, which links to it directly. The developer has no reason to set up an MCP tunnel. Tunnels, available in Claude Enterprise, give Claude a path to an MCP server inside a private network. They fit when the server can't have a public endpoint or when inbound traffic from Anthropic's IP addresses can't be allowed. The glossary server is already reachable from the internet, so the custom connector is the right route.